`budget_tokens`, the thinking budget in the Claude API's deprecated extended thinking mode, interacts with caching. If its value differs from one request to the next, cached messages miss. A conversation should therefore use a single budget from its first request to its last. For example, a chat with Claude Haiku 4.5 that begins at 10,000 tokens should keep sending 10,000 on later turns.